**Q: How does the CEO of Advantage Solutions describe what AI is for?**

Dave Peacock, CEO of Advantage Solutions, calls AI "an enabler." In Anthropic's case study on the retail services company's use of Claude, he said: "The way I think about AI is simple: it's an enabler." He named three groups it serves. For teammates, it enables more meaningful work. For leaders, it enables faster and better decisions. For customers he spoke of the future, saying that "increasingly, it's going to enable us to show up for our customers in ways that truly set Advantage apart." Peacock was himself among the more than 150 senior executives and leaders whom Advantage Solutions trained on Claude.